**Microsoft Foundry, Bedrock and Google-managed Google Cloud: where profiles live**

Microsoft Foundry, Amazon Bedrock and Claude Models on Google Cloud (Google managed) are not where user profiles get created. User profiles, which attribute Claude requests to end customers, belong to an Anthropic organization on some other platform, usually the Claude API. The credentials of that organization have a single job, managing the profiles. Requests to Claude are unaffected by them and continue to authenticate with the credentials of the cloud platform.